**Green, yellow and red for context usage in the Claude Code status line**

A red context bar in Claude Code's multi-line status line example means usage has reached 90% or higher. Yellow covers 70-89%, and anything below 70% stays green. The status line is the bar at the bottom of Claude Code showing a script's output, and these cutoffs are written in the example script itself. The number compared against them comes from the stdin JSON field `context_window.used_percentage`. In Python:

```python
pct = int(data.get('context_window', {}).get('used_percentage', 0) or 0)
bar_color = RED if pct >= 90 else YELLOW if pct >= 70 else GREEN
```